**An exported value that Claude Code replaces**

Say you run `export API_TIMEOUT_MS="1200000"` before `claude`, while a settings file lists a different `API_TIMEOUT_MS` under its `env` key. In most sessions Claude Code ends up using the file's value rather than the exported one. The inherited variable gets overwritten when the `env` entries are written into the process environment. Exceptions exist in two forms: some kinds of session retain what the shell passed in, and a small number of variables are special-cased.